**`Federation.Rules.Workspaces.Remove` (Anthropic Go SDK)**

`client.Organization.Federation.Rules.Workspaces.Remove` in the Anthropic Go SDK calls DELETE /v1/organizations/federation_rules/{federation_rule_id}/workspaces/{workspace_id} and returns `*anthropic.OrganizationFederationRuleWorkspaceRemoveResponse`. Its arguments are a context, a workspace ID, and an `anthropic.OrganizationFederationRuleWorkspaceRemoveParams` body. The positional string here is the workspace ID. That differs from `List` and `Add` on the same `Workspaces` group, where the positional string is the federation rule ID.

```go
client.Organization.Federation.Rules.Workspaces.Remove(ctx context.Context, workspaceID string, body anthropic.OrganizationFederationRuleWorkspaceRemoveParams) (*anthropic.OrganizationFederationRuleWorkspaceRemoveResponse, error)
```